**So our live Linked billing app has a `127.0.0.1` redirect URI and I want to switch it to `[::1]`. Nobody can prove ownership of a loopback address, so this should be a harmless edit that skips review, right?**

Half right. Redirect URIs on `localhost`, `127.0.0.1`, or `[::1]` are local: they don't need to be on your homepage's domain, and the Claude Console doesn't check them for domain proof. Editing one on a live app still sends the app to Anthropic's review, though. Until the change is approved, only people on the app's **Test users** list can make new connections, while customers who already linked stay linked. The exception is an organization with invoiced billing, where no change starts a review. Linked billing is part of Claude Platform OAuth, in beta.